Does a team that already leans on an AI assistant every day need convincing to adopt a more automated tool from the same maker? A change-management consultant preparing a rollout plan might look at HubSpot's experience with Claude Cowork. Chloe Tambe, Director of AI Transformation at HubSpot, said the HubSpot Marketing team was not new to Claude when Cowork arrived. Its marketers were already extensive users of individual chats, shared projects, artifacts, and integrations woven into daily work. Because of that background, Tambe said, the team's question was not "should we try this?" but "how fast can we go further?" In her account, the earlier familiarity with Claude shaped how the team approached Cowork from the start.